**Identifiers that begin with `capp_`**

The prefix `capp_` opens the identifier of a Claude Tag Bundle, a named set of access for Claude in a Slack channel or Slack workspace. When a request needs to say which Bundle to update, this string goes at the end of the path `/v1/organizations/claude_tag/bundles/`. In the Claude API's beta Update Bundle endpoint, that position is the `bundle_id` path parameter.